**Q: Our services still use Honeycomb Beelines, and a colleague told me they're End of Life and that the Honeycomb plugin for Claude has a skill for getting off them. Is that right?**

Your colleague has it right on both counts. The Honeycomb plugin's listing in the Claude plugin marketplace marks Honeycomb Beelines as End of Life, and the plugin includes a skill called `beeline-migration` that covers migrating from Beelines to OpenTelemetry. The skill lists trigger phrases, meaning the wordings of a request that it is meant to respond to. Among them are "migrate from Beelines", "upgrade from Beeline to OpenTelemetry", "migrate to OTel" and "replace Beelines". OTel is a short form of OpenTelemetry.